"I removed every beta name from my calls, so why do responses still contain `display_title`?" A developer maintaining a Python tool for warehouse inventory reports is stuck on this while updating the code that manages Claude's uploaded instruction folders.

The likely cause is the SDK release. Those folders are Agent Skills, and earlier SDK releases send the `skills-2025-10-02` beta header from `client.beta.skills` even when the caller passes no beta names. The header brings back the beta response shapes, including `display_title`.

There are two ways out. The developer can call `client.skills` instead, or keep `client.beta.skills` and upgrade to a release that no longer sends the header. For the Python SDK, that is 1.2.0 or later. Staying on the beta namespace during a migration off `skills-2025-10-02` works only on such releases.